**`process_tool_with_maybe_batch`**

`process_tool_with_maybe_batch(tool_call.name, tool_call.input)` computes the content of each `tool_result` (the block returning tool output to Claude) in the Claude Cookbook batch tool notebook of March 5, 2025, written in Python. `batch_tool` is an optional meta-tool that wraps calls to other tools, and the helper unpacks it. Any other name passes to `process_tool_call`, which runs `get_weather` or `get_time`. One loop thus covers both direct parallel calls and a single batch call.

```python
def process_tool_with_maybe_batch(tool_name, tool_input):
    if tool_name == "batch_tool":
        results = []
        for invocation in tool_input["invocations"]:
            results.append(
                process_tool_call(invocation["name"], json.loads(invocation["arguments"]))
            )
        return "\n".join(results)
    else:
        return process_tool_call(tool_name, tool_input)
```